**Can a TLS-intercepting proxy see the MCP tunnel setup token, and does that matter?**

*I've run plenty of workloads through inspecting proxies. For a Claude Enterprise MCP tunnel, I want to know what gets exposed when the setup component talks to Anthropic through one.*

Yes on both counts. An HTTP forward proxy that intercepts TLS is able to read any setup token, which is one of the tunnel's tokens and accompanies the setup component's requests.

It matters because of what the token permits: whoever holds a setup token can add a certificate authority (CA) to the tunnel or revoke one. Exempting the tunnel client from inspection doesn't change this, because the forward proxy still sees the setup component's requests and their setup token.